A nightly Python job at a wholesale florist should kick off the restocking agent that was designed and tested in the Claude Console. The developer's first draft names both arguments symmetrically, `agent_id` and `environment_id`, and he wants to confirm the call before scheduling it.

For Claude Managed Agents, which is in beta, a Python session is created through `client.beta.sessions.create`, and the two names are not symmetrical:

```python
session = client.beta.sessions.create(
    agent="agent_01J8XkN5uT3vHpLqRfWdY2",
    environment_id="env_01K2mPsT7hNwR4jXuLvCqD8",
    title="My first session",
)
```

The `agent` argument takes the agent ID, and `environment_id` takes the environment ID. Both values are copied from Console, so the florist's own IDs go in place of the example strings. The `title` argument gives the session a name, here "My first session". The fix to his draft is to rename `agent_id` to `agent`.